When a sign-in token has to carry an audience (`aud`) matching a resource that an organization controls, Anthropic's default multi-tenant Entra app cannot be used for the Claude Office add-in. The same holds for a tenant in a sovereign Microsoft cloud, where Anthropic's app is absent. In either situation the organization registers its own Entra (Azure AD) app in its own tenant, following the registration steps documented in the claude-for-msft-365-install plugin from the anthropics/financial-services repository on GitHub.